Plugin authors who want to see how a large Claude Code plugin with MCP integration can be organized have a worked sample in Anthropic's anthropics/claude-plugins-official repository. That sample is a fictional DevOps automation plugin, enterprise-devops, presented as complex and enterprise-grade. It lives inside the plugin-dev plugin, under the plugin-structure skill, in `examples/advanced-plugin.md`, whose title is "Advanced Plugin Example".